"Continuing the conversation", part of Anthropic's Refusals and fallback page, gives the full list of blocks to omit from a Claude API turn that contains a `fallback` block. It asks the client to leave out the `thinking`, `redacted_thinking`, client-side `tool_use` and unpaired `server_tool_use` blocks that come before the final `fallback` block. This does not break preserved thinking's prefix check, which tests that the conversation before a replayed thinking block is unchanged, when the omission starts the first time the turn is sent back and the `fallback` block keeps its position.